SQLite, PostgreSQL 16 and Redis 7 are the databases in a Claude Managed Agents (beta) cloud sandbox. SQLite is reached through language bindings, for example Python's `sqlite3` module. PostgreSQL comes with its server and the `psql` client, and Redis with its server and `redis-cli`. Both servers are installed but not running by default, so the agent has to start one before using it.

```python
import sqlite3
```